**Briefing for estimators: caveats to expect at Gate 3**

Gate 3 is the stop in the `rfq-to-quote` skill of Anthropic's Claude for Manufacturing plugin where an estimator confirms or corrects the draft geometry estimate from step 7. Several caveats reach the estimator there.

**A Path B line may have run as C2.** Path B adapts another part's model; C2 builds from the drawing. When B could not run, Claude reports it in one line naming both paths, such as *"Path B: PN-4402-A model not on file; built from the drawing as C2."* The estimate then reads `geometry_path: C2`, `origin: built_from_drawing` and `base_model_ref: null`, and the first entry in `questions_for_estimator` gives the fallback and its reason.

**Some connector calls are untested.** If Path B did run, Claude says that its open, save-as-new and untouched-check calls have not been run through the connector. A Path C1 line (STEP file, no drawing) always states that STEP import through the connector is unverified.

**A text-only line has visible gaps.** Path A covers specifications such as *"a 4140 bracket, 2 x 1.25 x 0.75 in, one 0.500 in through-bore."* Any dimension the text omits sits on `unreadables` as a question to the customer, and a feature that cannot be built without it is not built. An unstated tolerance is null on the same list, and the plant's usual tolerance is not filled in, because no drawing means no general note.

**Approval cannot firm up Path A.** The line is a ROM, a rough order of magnitude. The `quote-build` skill marks it ROM internally and presents it to the customer as a budgetary estimate. Neither a Gate 3 yes nor an override alters that, and a hand-entered feature list used without Fusion (`origin: hand_entered`) remains a ROM. A firm quote requires a drawing, which re-runs step 7 as C2.